**`pr.kind`**

`pr.kind` is a Claude Code status line field, read by the script from JSON on stdin, whose value is `mr` when `pr` describes a GitLab merge request. It is absent for GitHub pull requests and requires Claude Code v2.1.234 or later. In a repository with a GitLab remote, the `pr` fields come from the branch's open merge request, so `pr.number` is the merge request number. For a merge request, `review_state` is `approved` when GitLab reports it mergeable, `draft` for a draft, and `pending` for any other open state.